**Questions about the later modules of "Claude with Google Cloud's Vertex AI"**

These answers concern the Claude Academy course "Claude with Google Cloud's Vertex AI".

*I can't find prompt caching in the prompt engineering module. Where is it?*
Prompt caching is taught in Features of Claude, through the lessons "Prompt caching", "Rules of prompt caching" and "Prompt caching in action". That module also covers extended thinking, image support and citations.

*Which module teaches MCP?*
The module named Model Context Protocol, which MCP abbreviates. Its lessons cover MCP clients, defining tools with MCP, the server inspector and implementing a client. Resources get two lessons, one on defining them and one on accessing them. Prompts also get two, one on defining prompts and one on using prompts in the client.

*Where does the course compare agents with workflows?*
The lesson "Workflows vs agents" closes the teaching in the Agents and workflows module. Before it come parallelization workflows, chaining workflows, routing workflows, agents and tools, and environment inspection.

*I finished the quiz on agents and workflows. Is that the last one?*
It is not. That 5-minute quiz is quiz 8 of 9, and the Final assessment quiz follows it.

*How do the 9 quizzes add up?*
Eight of them sit at the end of the eight topic modules, one per module. The ninth is the Final assessment quiz. After it, the course lists a completion badge.